A research lab's systems administrator has set retention periods for Claude Desktop sessions. Now the team is writing its annual report and wants to look back through old work, so he needs deletion paused for a while. His first idea is to raise every retention number and remember to lower each one later.

A single switch fits better. Claude Desktop v1.52386.0 (2026-09-10) added the boolean managed configuration key `sessionRetentionHold`, which suspends session deletion. That name is the MDM key, used for plist or registry deployment through device management.

The JSON name is different, which is easy to miss. In a local configuration file or bootstrap remote configuration, the setting is `sessionRetention.legalHold`, beside `chatDays`, `coworkDays` and `codeDays`:

```json
{
  "sessionRetention": {
    "legalHold": true
  }
}
```